**Q: First week building on Claude Platform. There are several models and I have no basis for choosing. Is there a sensible default?**

A: Yes. Begin with Claude Opus 5.6, whose model ID on the Claude API is `claude-opus-5-6`. It is the recommended starting point for most workloads. The model is built for long-running agentic coding, meaning agents that keep working on code by themselves for several hours, and for knowledge work. Check one condition before your first call: Claude Opus 5.6 requires 30-day data retention unless your organization is eligible to use it with zero data retention. On the Claude API, a request that doesn't meet this requirement returns a 400 error.